# Pre-flight checklist for a Claude Enterprise Compliance Access Key

A Compliance Access Key (`sk-ant-api01-...`) is the Compliance API credential for organizations in a Claude Enterprise tenant. Confirm each item before anyone creates one.

- [ ] **The Compliance API is on.** The primary owner enables it on the claude.ai API settings page. When the parent organization is enrolled in Centralized Management, a parent organization owner does it at `admin.claude.com/api-keys` instead.
- [ ] **The effects of enablement are understood.** Activity recording starts. For Claude Enterprise organizations, so does transcript capture for local sessions, meaning sessions on users' machines.
- [ ] **The right person is creating the key.** In claude.ai that is a primary owner or an organization owner. Organization admins in the Claude Console create a different type, the Console Admin API key, at `platform.claude.com/keys/admin-keys`.
- [ ] **Coverage is decided.** A key's access is set at the moment of creation. Unless it is created at admin.claude.com, a new key covers a single organization.
- [ ] **The read scope has been weighed.** With `read:compliance_user_data`, the holder can read every chat, file, project and session transcript across the organizations the key covers. That includes content the primary owner has not seen.
- [ ] **The delete scope has been weighed.** With `delete:compliance_user_data`, the holder can remove chats, files, projects and code artifacts, and the removal is permanent.
- [ ] **Storage is ready.** The key goes into a secrets manager, handled as a production database credential would be. It never goes into source control or SIEM forwarder configuration, and Console Admin API keys follow the same rule.